**If `dialogExpiry` is configured and I also set a dialog timeout env var, which wins? Can I remove the deadline?**

The environment variable wins. In Claude Code, `CLAUDE_CODE_USER_DIALOG_TIMEOUT_MS` defines the deadline, in milliseconds, for the same dialogs that the `dialogExpiry` setting governs, and it takes priority over that setting. To have no deadline at all, use `0` or any negative number:

```bash
export CLAUDE_CODE_USER_DIALOG_TIMEOUT_MS=0
claude
```

A positive value such as `60000` gives those dialogs one minute. Don't place the variable in project or local settings, because Claude Code disregards it there and your override won't apply.